**A deleted item that is still in the list**

An event planner tidies up Cowork in Claude Desktop after a conference. She deletes a dozen tasks and a Dispatch chat, then notices that one task is still there with an error beside it. She wonders whether the app is broken.

The behavior is deliberate. Claude Desktop v4.29.0 (2026-10-27) changed deleting a Cowork task or a Dispatch chat so that, when the deletion can't be completed, the item is kept with an error and the user can try again. The planner deletes the remaining task a second time.

The same release made one more change: deleting a Dispatch chat also removes earlier copies of it on the computer. She should not count on an earlier local copy of the conference chat remaining after she deletes it.